**Doing the work and watching the work hit different limits**

Two kinds of traffic surround a workflow run in Claude Managed Agents (beta). The run's threads call models, and the client checks on progress. For the first, the remedy is spare capacity or a request for higher limits, since those calls compete with the organization's other traffic under each model's Messages API rate limits. For the second, the remedy is the session's event stream, since repeatedly fetching the session, threads or events consumes the Managed Agents read limit.